`eligibility_list_not_found` is one of the error codes of the Eligibility Lists endpoints in the Claude API's beta User Profiles area. Returned with HTTP status 404, it means that no version of an eligibility list that the organization can read has the given ID. The accompanying details object is `BetaEligibilityListNotFoundErrorDetails`, whose `error_code` field repeats the code.

```
BetaEligibilityListNotFoundErrorDetails object
  error_code: "eligibility_list_not_found"
```